An agent that makes many tool calls can fill its context with raw results. One way to avoid this is to handle those results in a code-execution sandbox, where the agent's code loops over calls, filters what comes back and aggregates it, so that nothing but the final output enters context. Anthropic calls this programmatic tool calling and lists it among the context-efficiency patterns for clients of the Model Context Protocol (MCP), the protocol that connects agents to external tools and data.